While tidying a configuration file, the lone developer of a museum audio-guide service notices that the model writing her exhibit scripts, `claude-fable-5`, now carries the label "legacy." She wonders whether her requests are about to stop working.

They still work. Claude Fable 5, released June 9, 2026, has the status "Active (legacy)" on Claude Platform, which means it remains available while no longer being the current model in its family. That role belongs to Claude Fable 5.2, and Anthropic's advice is that developers on Claude Fable 5 should consider migrating to it. She can leave today's scripts running on Claude Fable 5, read the migration guide covering what changes between Claude Fable 5 and Claude Fable 5.2, and schedule the move as planned work.